OpenRush's listing in the Claude marketplace names four situations in which the plugin is useful. The first is finding keywords to target, and the second is seeing why a competitor outranks you. The third is tracking your website traffic over time, and the fourth is seeing which campaigns are paying off. OpenRush is a plugin for SEO and competitor analysis that connects to Claude.